**When Office keeps using an old Claude add-in manifest**

Office can go on loading the previous manifest of a Claude for M365 add-in after an admin redeploys an edited one from the Microsoft 365 admin center. This can happen when the edited file carries the same version number as before, since Microsoft's rule is that each manifest change needs a higher number. The step that prevents it comes before redeployment: increase the value in the manifest's `<Version>` element, such as turning `1.0.0.1` into `1.0.0.2`.